"When my nightly job trades its identity token for Anthropic access, who is it acting as?" asks Owen, a data engineer who had assumed the job might run under his own user account.

The answer lives in the `target` argument of `anthropic_federation_rule`, a resource in the public beta Anthropic Terraform provider that binds an external OIDC identity to Anthropic and mints OAuth access tokens. The target is the identity that tokens minted via the rule act as. Currently it is always a `service_account` target, so Owen's job acts as a service account. He names it by its tagged ID, shown here with a placeholder:

```terraform
target = {
  service_account = { service_account_id = "svac_01SDCCSbTxrXDpWc1phhtcfK" }
}
```

The `target` argument is required on every rule.